**Q: Per-turn token counts in the computer-use-best-practices agent (Anthropic's claude-quickstarts): where?**

In the terminal, on a dim line beginning with `[usage]` that the agent prints each turn, after the model's streamed response and the tool result. Its shape is:

```
[usage] in=… cache_read=… out=… | cache_eff=…% | 12.3s
```

The fields `in`, `cache_read` and `out` are the token counts for that turn. `cache_eff` is the prompt-cache efficiency, expressed as a percentage, and the last value is a time in seconds (`12.3s` in this sample). The figures describe the single turn, so reading successive `[usage]` lines shows how token use and caching change as a task goes on.